After moving to a new city for a warehouse job, Nia feels lonely most evenings. She has asked Claude to help her rehearse what she would say if she phoned for support, but she keeps putting it off. She feels her problems aren't bad enough, and she doesn't want to give her name.

A crisis helpline, which she can find at claude.findahelpline.com, requires none of that rehearsal. No special preparation or script is needed, and opening with "I'm not sure where to start" works fine. The responder will ask some questions, and Nia controls what she shares. She can stay anonymous, since there is no requirement to provide a name or identifying details. Being in crisis isn't a condition either: many people reach out when they are stressed, lonely, or having a hard day.